Every week, Fatima's IT operations queue fills with tickets from developers asking permission to try an AI model. She answers each one by hand, checking which models are allowed and whether the team has money left. She wants to make those decisions once and stop handling them ticket by ticket.

Kilo by Anaconda, an AI coding agent on the Claude marketplace, lists this under "Governance built in". According to the listing, an organization sets three things once: model allowlists (the lists of models that are approved for use), regions and team budgets. The listing adds that SSO, OIDC and SCIM, which concern sign-in and user provisioning, are already set up. The stated effect is that developers can use approved models without filing a request, which is the step that currently produces Fatima's tickets.